`delete:compliance_user_data` is the Compliance API scope that lets an Enterprise Admin API key delete chats, files, projects, project documents and code artifacts, such as Claude Docs documents. Deleting a chat also deletes the chat's other artifacts, but its code artifacts are not deleted with it. The scope works only while the Compliance API is on.